**The token a browser receives in a Zoom UI Toolkit app**

Short-lived tokens are what the browser should get in a Zoom UI Toolkit app built on the Video SDK, and the server is where they should be generated. This guidance comes from the partner-built Zoom plugin for Claude in Anthropic's knowledge-work-plugins GitHub repository. Its UI Toolkit environment-variables reference treats the token as a value that exists only at runtime rather than as one of the standard `.env` keys, and the name it uses for the value is `VIDEO_SDK_JWT`.